**Q: My manager keeps asking for extra fields in the data we extract with Claude on Amazon Bedrock. We use the catch-all `to_json` tool. I assume each new field means editing the tool's schema?**

It doesn't. In the flexible approach from the Claude Academy course "Claude with Amazon Bedrock", the `to_json` schema accepts any object structure, so it stays as it is. The structure lives in your prompt, and changing the extracted data only requires updating that prompt.

Suppose your prompt already asks for an article's title, author and topics, and you now want the number of topics as well. Add one line to the structure in the prompt:

```python
"num_topics": int # Number of topics mentioned
```

That line adds the field with no schema modification.